`aws_region:` is the keyword that tells the Ruby SDK's `Anthropic::BedrockMantleClient` which AWS region to use for Claude in Amazon Bedrock on `bedrock-mantle`. The resulting client's `messages.create` method takes `model:`, `max_tokens:` and `messages:`. To isolate the first text block of the reply, filter the content with `grep` on `Anthropic::Models::TextBlock` and take `first`.

```ruby
require "anthropic"

client = Anthropic::BedrockMantleClient.new(aws_region: "us-east-1")

message = client.messages.create(
  model: "anthropic.claude-haiku-4-5",
  max_tokens: 1024,
  messages: [{role: "user", content: "List two uses for a paperclip."}]
)

text_block = message.content.grep(Anthropic::Models::TextBlock).first
puts text_block.text if text_block
```